**Briefing: what Claude Code is told to do during guided setup of the CopilotKit finance demo**

Anthropic's claude-quickstarts repository contains a finance assistant demo that pairs Claude Managed Agents with CopilotKit, in `managed-agents/copilot-kit-ag-ui`. Its project file, CLAUDE.md, gives Claude Code instructions for when a user asks to be walked through setup, as with this command from the demo's directory:

```sh
claude "walk me through setting up this demo"
```

**Method.** CLAUDE.md asks Claude Code to proceed one step at a time, to run commands on the user's behalf where possible, and to check each result before starting the next step.

**Order of work.** First comes the Node check, where `node --version` has to show 22 or newer, and second the credentials check. Installation follows with `npm install` in the quickstart directory, the root of an npm workspace. Provisioning is fourth, through `ant apply --yes agents environments`, and `npm run dev` is the fifth and last step.

**A point of caution.** Provisioning can stop with the message `refusing to apply`. That output means someone changed or archived a resource in the Console. The instruction to Claude Code is to show the user the reason before reaching for `--force`.

**Handover.** Once the app is running, the user opens http://localhost:5173. Claude Code is told to suggest a first prompt, and the file's example asks what investing $500/month at a 7% annual return would produce in 20 years. It is also told to point out the Console trace URL, which the server writes to its log for every session.